**How do I get Safety Cases delivered into our bucket?**

*Our Claude Platform workspace has been on Enterprise Frontier Safeguards for a while. We skipped that part at setup.*

You can still add it. On the Data retention page in the Claude Console, switch to the workspace, select your bucket under **Safety Case and Transcript storage**, and save. That setting decides where Anthropic sends Transcripts and Safety Cases for your team to read. It's optional in Enterprise Frontier Safeguards (beta), and you can fill it in during setup or afterward.

Check what skipping it has meant for you. While the value is **Not copied to your storage**, your team gets Safety Cases only if your organization has access to the Safety Cases API.